# How to Tune the Business-Pulse Thresholds

The business-pulse skill belongs to Anthropic's Small Business plugin in the repository anthropics/knowledge-work-plugins. The red, yellow and green cutoffs for each section of its pulse report live in `small-business/skills/business-pulse/reference/thresholds.md`. They are defaults for small and medium businesses, written to be edited to fit the owner's actual targets and plan.

**1. Read the note on the first pulse.** A threshold marked `# TODO: confirm with owner` should produce a note at the top of the first pulse output, which tells the owner to tune it. The green cash runway line carries that marker:

```
- 🟢 ≥ 6 months  # TODO: confirm with owner
```

**2. Confirm the monthly revenue target.** Pipeline coverage is the weighted pipeline divided by the monthly revenue target, and the file flags that target for confirmation:

```
**Pipeline coverage** (weighted pipeline ÷ monthly revenue target)  # TODO: confirm target with owner
```

Coverage of 2x the target or more is green, 1–2x is yellow, and below 1x is red.

**3. Decide on the stale-deal window.** By default a deal with no activity in 7 or more days is flagged as stale, and a comment notes an alternative:

```
**Stale deal**: no activity in 7+ days → flag  # TODO: owner may prefer 14 days
```

A slipped deal, meaning an open deal whose close date is in the past, is always flagged.

**4. Revisit after 4 weeks of use.** The file calls its defaults conservative starting points, under which a healthy business will feel like it is always green. It advises tightening them to reflect where the owner actually wants to act.